**Q: I recall that some of the Claude API's beta credential errors return a credential ID in their details, not just a code. Is my memory correct?**

It is. Two error details objects in the Claude API's Beta reference include a `credential_id` string alongside `error_code`:

```
BetaCredentialAlreadyExistsErrorDetails
  credential_id: string
  error_code: "credential_already_exists"

BetaCredentialHostInUseErrorDetails
  credential_id: string
  error_code: "credential_host_in_use"
```

In both types, `credential_id` is a credential's identifier, and it starts with the prefix `apc_`. Other credential details objects, such as `BetaCredentialReadOnlyErrorDetails` and `BetaCredentialLimitExceededErrorDetails`, list only their `error_code` field.